**Subclasses of `AnthropicException`**

A subclass of `AnthropicException` is what the Anthropic Java SDK throws whenever a request fails. The causes include a connection failure and an error response from the Claude API. All of these exceptions are unchecked, so Java code compiles without a `catch` block or a `throws` clause for them. Catching the parent class handles failures of either cause in one place; `params` below is a `MessageCreateParams`.

```java
try {
    Message message = client.messages().create(params);
} catch (AnthropicException e) {
    System.out.println("Request failed: " + e);
}
```